A support engineer at a travel startup maintains a table in a Go service that maps Claude API error codes to messages her colleagues can act on. Unknown codes fall through to a generic line, and she wants to bring the table up to date after upgrading the SDK.

Three December 2026 releases of the Anthropic Go SDK added error codes:

- Version 2.22.0 (2026-12-14) added `mcp_server_name_invalid`.
- Version 2.25.0 (2026-12-18) added `organization_mcp_servers_disabled`, `organization_media_urls_disabled` and `schema_compilation_rate_limit_exceeded`.
- Version 2.26.0 (2026-12-21) added `cmek_not_approved` to message creation.

Version 2.26.0 or later includes all five. She gives each code its own row in the table and handles `cmek_not_approved` where the service creates messages.